The first handler on the to-do list for a firmware-manual lookup agent is "go to a page". Its author needs two answers: where the address arrives, and how to tell Claude which tab is now open.

In Claude Platform's browser use tool (`browser_toolset_20260801`), that action is the member tool `navigate`. The address comes in the `url` field of the call's `input`:

```json
{ "url": "https://example.com/docs" }
```

After the application's own browser loads the page, the `tool_result` reports the tab in a content block of type `browser_state`. The block holds a `tabs` array whose entries give an ID, a title, an address, and an active flag:

```json
{
  "type": "browser_state",
  "tabs": [
    {
      "tab_id": "tab-1",
      "title": "Documentation",
      "url": "https://example.com/docs",
      "active": true
    }
  ]
}
```

The enclosing result also carries the call's `tool_use_id` and echoes `"toolset_name": "browser"`.